Daniel runs a small newsletter and is following a notebook to build a news chatbot over a weekend. He loaded tens of thousands of articles, yet after one cell only a few hundred remain, and he suspects a bug. The cut is deliberate. The March 2024 Claude Cookbook tutorial on RAG with Claude and MongoDB limits its demo to 500 documents because of the rate limit on the VoyageAI API, the service that turns each article into an embedding vector.

```python
max_documents = 500
if len(combined_df) > max_documents:
    combined_df = combined_df[:max_documents]
```

In this Python code, `combined_df` is the pandas DataFrame of downloaded articles. The slice keeps the first 500 rows and runs only when the DataFrame is longer than that. VoyageAI describes its rate limits at https://docs.voyageai.com/docs/rate-limits.